**Q: We use Claude Desktop's automatic import, and some of our computers moved over weeks ago. What does it carry across now, and did the early movers miss out?**

They did not. Claude Desktop v2.31226.0 (2026-10-08) widened the managed setting `claudeAiImport.automatic3pImport`, and the wider import also applied on computers that had moved under an earlier release. That release added these items:

- Cowork artifacts, projects, memory and global instructions
- scheduled tasks from Cowork and Code
- uploaded plugins, unless `userPluginUploadsEnabled` is off
- saved skills, unless `skillCreationEnabled` is off
- the optional plugins a user had on from the organization's plugins directory, or from a marketplace served from its gateway's or bootstrap server's own address

If uploaded plugins or saved skills are missing, look at those two keys first.